**The Deal Flow Digest Slide: Purpose and Structure**

The funding-digest skill belongs to the S&P Global partner-built plugin in the anthropics/financial-services repository. It turns recent funding-round data from S&P Global Capital IQ into a one-page PowerPoint briefing. Step 7 of its workflow is where the slide gets built. Before creating the slide, Claude is told to read two reference files, `/mnt/skills/public/pptx/SKILL.md` and `/mnt/skills/public/pptx/pptxgenjs.md`. It then creates a single-slide presentation with `pptxgenjs`, the library those files cover.

The design goal is a page that carries a lot of information while staying visually clean. The skill frames the target as an "executive dashboard" and names the thing to avoid as a "wall of text."

From top to bottom, the slide has five parts. A header reading "DEAL FLOW DIGEST" carries the period, the sectors and the date. Beneath it sits a row of four stat cards, which are large-number callouts. A Key Takeaways section follows, with company logos beside each line. Next comes the Top Deals table. The page ends with a footer that holds a source line and the AI disclaimer.

The source line is small medium-gray text following the template "Deal Flow Digest · [Period] · Sources: S&P Global Capital IQ · Generated [Date]".

Visually, the skill wants the slide to resemble a high-end financial brief. Its philosophy is minimal and monochrome-first, so black, white and gray dominate. Color appears only where it conveys meaning, such as red for a down round or green for a standout metric, or where a reader would expect it, as with company logos. Background fills, accent bars and gradient effects never receive color for decoration.